A hash reading `{ type: :tokens, total: 64_000 }` expresses a budget of 64,000 tokens in a Ruby request to Claude Opus 5.6. It appears next to `max_tokens`, `tools` and `messages`, under `output_config`. The feature is in beta, so the request uses `client.beta.messages.create` and lists `task-budgets-2026-03-13` in `betas:`. Its name is task budgets, and the key that holds the hash is `task_budget`.

```ruby
budget = { type: :tokens, total: 64_000 }

client.beta.messages.create(
  model: :"claude-opus-5-6",
  betas: ["task-budgets-2026-03-13"],
  max_tokens: 16000,
  tools: tools,
  messages: messages,
  output_config: { task_budget: budget }
)
```